**A cloud task waiting on an MCP server**

When Claude's task in a Claude Code cloud session waits on an MCP server's request, the server needs something from the user. If a card shows up in the Desktop app's **Code** tab or at claude.ai/code, the user replies there. A card with fields is completed and sent with **Submit**. For a link, the sequence is **Open link**, completing the flow, and then **I'm done, continue**. Clicking **Decline** turns the request down. After the server responds, Claude resumes. These are elicitation requests, in form mode and URL mode respectively.